**Q: I'm filling in a readiness matrix. For task budgets, do the API surface and release status change from one platform to the next?**

Both columns are uniform: every row reads Messages API, Beta. Task budgets, which give Claude an advisory token total for a full agentic loop, are offered on six platforms:

- Claude API
- Claude Platform on AWS
- Claude Models on Google Cloud (Anthropic managed)
- Claude Models on Google Cloud (Google managed)
- Microsoft Foundry (hosted on Anthropic)
- Microsoft Foundry (hosted on Azure)

The required beta header is `task-budgets-2026-03-13`. Add a third column for models, since that part does vary: the Claude API lists 15 models and Foundry hosted on Azure lists 6. Claude Managed Agents gets a "not available" row, with session budgets as the alternative.